`data` and `next_page` make up the response of the shares endpoint in the Claude Enterprise Plugins API, with `data` holding `plugin_share` objects for a member-owned plugin. An empty page is the whole list only if `next_page` is `null`. The Python SDK handles the paging: iterating over `client.organization.plugins.shares.list` fetches more pages as needed.

```python
client = anthropic.Anthropic()

shares = client.organization.plugins.shares.list("plugin_01Mr2wP7sU3aJ8vX5cY6nS9t")

for share in shares:
    print(f"plugin_id: {share.plugin_id}")
```